**Q: We want changes captured at the source and landed in our data lake through Confluent Cloud. I've heard the CDC skill in the Streaming Skills Plugin only handles Avro, though. True?**

No, Avro is not the only format. According to the plugin's marketplace listing, the formats supported by the `confluent-cloud-cdc-tableflow` skill include JSON_SR as well as Avro. The skill sets up end-to-end Change Data Capture (CDC) pipelines on Confluent Cloud from three pieces. Debezium source connectors sit at the start of the pipeline, Flink handles transformation, and Tableflow provides the data lake integration. That covers the whole route you describe, from the source connector through to the lake.